A calendar view of scheduled Claude Managed Agents deployments has to react to several changes, and each one maps to a webhook type. Editing a schedule or another property sends `deployment.updated`. Stopping and resuming the schedule send `deployment.paused` and `deployment.unpaused`. A new entry comes from `deployment.created`, and permanent removal comes from `deployment.deleted`. The view should also expect archival that nobody requested on the deployment itself, since archiving or deleting the agent has that effect. Direct or indirect, archival is reported as `deployment.archived`.